# How to start an Optimization Function Selection session

Optimization Function Selection is Skill 3 of the scientific-problem-selection skill in Anthropic's bio-research plugin. It helps a scientist decide how a project should be evaluated by picking an optimization function, the pair of axes on which impact is scored. The skill describes impact assessment as being about ensuring that work matters in the way the scientist wants it to matter, and says that it isn't about ego.

1. **Begin early.** The skill advises discussing the framework with mentors before being 2 years into a project, and states that explicit framing prevents years of misalignment.

2. **Answer the three Phase 1 questions.** The skill instructs Claude to open with them:
   - What is the primary goal? The choices are A (understand how biology works), B (enable new experiments or capabilities), C (solve a practical problem) or D (something else).
   - What would success look like in 3-5 years?
   - Who cares if this succeeds?

3. **Select the function jointly.** Claude and the user choose the right optimization function together and position the work for maximum impact.

4. **Check the outcome against the indicators of good shape.** The skill lists six:
   - The optimization function is clearly stated.
   - At least one axis scores MEDIUM-HIGH.
   - The framework matches the project type.
   - Key stakeholders are aligned.
   - Communication signals the framework clearly.
   - The project is benchmarked against comparable work.